"Invalid frontmatter" is an error that can appear when uploading a skill for Claude. The troubleshooting chapter of Anthropic's "The Complete Guide to Building Skills for Claude" traces it to a YAML formatting issue in the frontmatter, the block of fields such as `name` and `description` in SKILL.md. The common mistakes are missing `---` delimiters and quotes that are never closed.

```yaml
# Wrong - missing delimiters
name: my-skill
description: Does things

# Wrong - unclosed quotes
name: my-skill
description: "Does things

# Correct
---
name: my-skill
description: Does things
---
```